**How a budget update resumes a paused session**

A budget update on a Claude Managed Agents (beta) session that was created with a budget automatically resumes work that paused at the cap. It comes in two kinds. One replaces the cap with a new `max_list_cost`, expressed in cents ("500" is $5), which must be strictly greater than the list cost that the session has consumed so far. The other removes the cap by passing `"budget": null`. Removal is one-way, since a session that has lost its budget can't be given one again.